**Q: I just triggered my Claude Managed Agents deployment manually and `last_run_at` didn't change. Bug?**

No, that is the defined behavior. In the Claude Managed Agents beta, `schedule.last_run_at` tracks scheduled runs only, and manual runs do not update it.

The value is the time at which the most recent scheduled run actually started, as a date-time string such as `"2026-03-16T16:00:09Z"`. It stays null until a scheduled run completes, so a deployment that has only been run by hand shows null there. Archiving doesn't clear it: the timestamp is preserved after the deployment is archived. If you monitor activity with this field, read it as the last scheduled run and not as the last run of any kind.